An accounting student building a practice balance sheet has finished assets and liabilities but is unsure which lines describe the owners' stake and how the statement closes. The balance sheet reference format in the financial-statements skill, found in the finance plugin of Anthropic's knowledge-work-plugins repository, lists five equity lines followed by two totals:

```
Stockholders' Equity
  Common stock
  Additional paid-in capital
  Retained earnings (accumulated deficit)
  Accumulated other comprehensive income (loss)
  Treasury stock
Total Stockholders' Equity

TOTAL LIABILITIES AND STOCKHOLDERS' EQUITY
```

Stockholders' equity comes after Total Liabilities in this format. Common stock leads, additional paid-in capital follows, and treasury stock is the last of the five. The parenthetical labels cover the negative cases: an accumulated deficit in place of retained earnings, and a loss in accumulated other comprehensive income. The final line combines liabilities with equity.